**Troubleshooting a Personal AI Use Policy**

A personal AI use policy is the document that learners assemble in the "Putting It All Together" lesson of Claude Academy's AI Fluency for Creative Work course. The entries below match weak spots in a draft to what the course teaches.

**The draft takes one stance on AI for everything you make.**
The course holds that AI usage has no single position. The decision belongs at the level of mode and task. Replace the blanket statement with decisions for your individual modes of work and tasks.

**The draft explains where you use AI and stops there.**
Three questions anchor the policy, and this draft covers only part of the first. A complete policy says where AI fits and also where it does not. It then says what you disclose and to whom, and it says when you will revisit it. Add an answer for each missing part.

**The draft never says when it will be reviewed.**
According to the course, a policy that lacks revision triggers goes stale, and it does so silently. Write down the triggers that will send you back to the policy.

**It is unclear whether your analysis shaped the draft.**
Use the lesson's reflection question as a check. It asks you to identify the single decision in your policy that would have been different, or absent, without the analysis behind it. Read through your decisions and pick out that one.